A university lab's research assistant, Mei, had Claude label a large set of interview excerpts in one bulk submission. When she tries to download the labels, the call fails with HTTP status 400, and the body contains the string `organization_on_hold`. She wonders whether her own wrapper script made that string up.

The string comes from the Claude API. Her download uses Retrieve Message Batch results, `GET /v1/messages/batches/{message_batch_id}/results`, which normally streams a `.jsonl` file with one line for each request in the Message Batch. `organization_on_hold` is one of the error codes listed for this endpoint. It is returned with HTTP status 400 as the value of `error.details.error_code` in the response body. Two other listed codes, `cmek_key_disabled` and `claude_code_key_creator_not_member`, use the same status, so Mei puts the exact code, not just the number 400, in her note to the lab's administrator.